**Q: Does smb-onboard show me what it pulled from my site, or just save it?**

It is told to show you first, every time. In Anthropic's Small Business plugin, the smb-onboard skill's website-research reference instructs Claude always to present its findings before storing anything, and to keep them short, since a wall of extracted facts is worse than the interview it was meant to replace. The reference's sample summary opens like this:

```
Read your site. Looks like: commercial HVAC repair and maintenance, Denver
metro, same-day service is a big deal to you — it's on every page. Found a
deep green and a slab serif in your branding.
```

It closes by asking, "Anything off, or should I use that for your reports too?"